**Before I write detection rules: what context around a conversation stays invisible to an Inference hooks server?**

Two things are never sent to your AI security server: system prompts and tool definitions. No rule can match on them.

A second group is uncertain. Content that a user provides outside a message might not be inspected, including saved preferences, project instructions, project documents and selected code. Don't design a rule that depends on seeing those.

For this Claude Enterprise feature, which requests an allow or deny verdict before inference, prompt and tool call requests can show your server message text, tool calls and their results, and text extracted from attachments. Write your rules against that material.